**Two of us disagree about self-hosted Claude Managed Agents. He imports a worker class, and I get mine from the client. Which of us has the real worker?**

You both do. The self-hosted worker class is `EnvironmentWorker`. He imports it directly, and your `client.beta.environments.work.worker(...)` call is a factory that returns that same class. In Python:

```python
from anthropic.lib.environments import EnvironmentWorker   # direct import

client.beta.environments.work.worker(...)                  # factory, same class
```

The `environments.work` namespace holds three more client methods alongside the factory: `poller`, `stats` and `stop`. The namespace is under `client.beta`, as Managed Agents is a beta feature.